`kubectl scale`, `kubectl wait`, and `kubectl delete` together shut down one environment ahead of a database swap for self-hosted Claude Managed Agents on Kubernetes:

```bash
kubectl -n cma scale deployment cma-dispatcher --replicas=0
kubectl -n cma wait --for=delete pod -l anthropic.com/role=dispatcher \
  --field-selector=status.phase=Running --timeout=2m
kubectl -n cma delete pod -l anthropic.com/role=sandbox
```

The first command scales the dispatcher, the component that manages sandboxes, to zero replicas. The second waits as long as 2 minutes for running dispatcher pods to be deleted. The third ends the sandbox pods. Run the set for each environment, with that environment's namespace after `-n`.